A marketing coordinator has never opened a terminal, yet her company now expects ideas to be saved in version control. She asks whether she has to learn git. Under Anthropic's AI-native SDLC playbook, she doesn't need to use it directly. Ideas are stored as `intent.md` proto-specs in a shared, version-controlled location the playbook calls the intent home. Setting that home up is a one-time task for the platform or engineering team: a technical team member stands it up and decides who can write to it, since many contributors will come from across the organization. Once the repository exists, a connector to the version-control system (GitHub, for example) lets Claude commit markdown files on a contributor's behalf from claude.ai or Cowork.